# Decision guide: where a Managed Agents setting belongs

When configuring Claude Managed Agents with the Anthropic TypeScript SDK (beta, under `client.beta`), most choices come down to picking the right place for a setting.

**Should it apply to the whole toolset or to one tool?** The `agent_toolset_20260401` entry in an agent's `tools` offers both. Put the baseline `enabled` and `permission_policy` values in `default_config`. Use the `configs` array to set a particular tool by `name`:

```typescript
{
  type: "agent_toolset_20260401",
  default_config: { enabled: true, permission_policy: { type: "auto" } },
  configs: [
    { name: "web_fetch", enabled: false },
    { name: "web_search", enabled: false },
  ],
}
```

**Should the web tools be on?** Look at the job description. If it calls for the web, set `enabled: true` on `web_fetch` or `web_search`. A broad or open-ended assignment does not qualify, so both remain disabled there.

**Should it hold for the agent or for one session?** The agent object is the home of `model`, `system` and `tools`. For a change limited to a single session, give that session's `agent` field the `agent_with_overrides` form.

**How often should the agent be created?** Once. Agents persist and carry versions, so store the ID from `agents.create` and reuse it in each `sessions.create`. Keep creation out of the request path.

**Files or code?** Prefer version-controlled files for agents and environments, synced by `ant apply`. In that arrangement the CLI owns the control plane, meaning create and update, while your application owns the data plane, meaning sessions started with the stored ID. Choose in-code creation when provisioning has to be programmatic.